`void main()` and `IO.println()` appear in Anthropic's Java SDK examples because those examples are JDK 25 compact source files, which use a bare entry point with no enclosing class. The SDK itself supports Java 8 and later. On a JDK earlier than 25, change each `IO.println(...)` to `System.out.println(...)` and move the body into `public static void main(String[] args)` inside a class. The Claude API calls need no edits.

```java
// JDK 25 compact source file
void main() {
    IO.println("Hello");
}
```